The **API keys** page in the Claude Console lists Developer API keys, the keys for APIs that call Claude, such as Messages. The Console drops the word "Developer" and labels each one simply an "API key". Like any API key on Claude Platform, such a key is a secret: you create it yourself, and it goes along with each request your code sends.